**Q: The under-25 judged field in the Claude Cookbook moderation example is null when an ad has no people in it. Null goes to review, so won't every landscape photo land in my review queue?**

It would if the rule checked that field alone. In "Content policy enforcement with Claude", judgment rules (rules built on a model-judged yes/no field) gate on their precondition. The synthetic under-25 rule first checks that people are depicted at all:

```json
{"all": [
  {"field": "people_depicted", "op": "eq", "value": true},
  {"field": "depicted_person_apparent_under_25", "op": "eq", "value": true}
]}
```

For a creative with no people, `people_depicted` is false, so the rule evaluates clear and the landscape shot isn't sent to review by this rule.